A solo developer building a recipe-planning app has given Claude three instruction bundles and called them `helper`, `data` and `claude-tools`. A month later he has to open each folder to remember its purpose.

These bundles are Agent Skills on Claude Platform, and all three names fall into categories Anthropic says to avoid. Vague names include `helper`, `utils` and `tools`. Overly generic names include `documents`, `data` and `files`. Names such as `anthropic-helper` and `claude-tools` contain reserved words: the `name` field in `SKILL.md` cannot include `anthropic` or `claude`, so his third name breaks a field rule as well as being unclear.

He can rename each Skill after the activity it performs, for example `scaling-recipes`, `analyzing-nutrition` and `building-grocery-lists`.